**Q: Are there any sample projects that combine Zoom's live meeting streams with AI, like summaries or speech-to-text?**

There are three in the AI integration list of the `zoom-rtms` skill, part of the partner-built Zoom plugin. All of them are samples for Zoom Realtime Media Streams (RTMS) and sit under the `zoom` account on GitHub. For summaries, look at `rtms-meeting-assistant-starter-kit`, an AI meeting assistant with summaries. The skill describes `arlo-meeting-assistant` as a production meeting assistant with a database. Speech-to-text is the subject of `videosdk-rtms-transcribe-audio`, which does Whisper transcription.